The `workspace_id` setting in a federation profile file chooses the workspace that the Anthropic Terraform provider uses on the Claude API. It applies when the Workload Identity Federation rule named in the profile covers all workspaces, or covers more than one. The profile is the JSON file saved as `configs/<name>.json` in the configuration directory and selected with `ANTHROPIC_PROFILE`.